Models overview is a page in the Claude Docs that gives more detailed information about Claude models. A knowledge cutoff, the date up to which a model's training data runs, is only one fact about a model; Claude Sonnet 5.6, for example, was trained on data up until October 2026. Anthropic points people who want more detail about its models to Models overview.